**Why does Doppel say manual patching of phishing detection isn't enough anymore?**

Because of how fast attackers now move. Anthropic's case study on Doppel says attackers can use AI to produce phishing pages, lookalike domains and voice clones in minutes, then run them over email, SMS, phone and social media simultaneously. Rahul Madduluri, Doppel's Co-founder and CTO, put the problem this way: "A defense that depends on someone investigating each miss and patching detection weeks later can't keep up with that." He added, "Our systems need to evolve at the rate attackers do." Doppel's response was to build a self-healing system, using Claude, that learns from real-world email threats.